# Troubleshooting: the Claude Desktop `.msix` package won't install on Windows

The `.msix` package is the Windows installer for Claude Desktop on third-party (3P), and it is the install that lets Claude run shell commands in tasks, where Claude works with files and tools on the user's device. Two error codes point to specific Windows policies.

## Error `0x80073CFF` during provisioning

Check the policy for apps that come from outside the Microsoft Store. Windows must allow trusted app packages to install from outside the Store. When your security baseline configures **Allow all trusted apps to install** (`ApplicationManagement/AllowAllTrustedApps`), set it to enabled. You do not need to turn on Windows Developer Mode.

## Error `0x800B010A` during installation

This failure appears on a device that is missing the required root certificate. If Windows policy turns off automatic updates of root certificates, make sure that one of these is in the computer's (Local Machine) **Trusted Root Certification Authorities** store:

- DigiCert Trusted Root G4
- DigiCert Assured ID Root CA

One of the two is enough. A device with neither fails the installation.

## Why staying on the legacy `.exe` install has a cost

Leaving a device on its legacy `.exe` install limits what it can do, because that install leaves out the virtual machine that Claude Desktop runs for tasks. Before Claude Desktop 20.10192.0, a device with that install cannot run tasks at all. From 20.10192.0 onward, tasks run there, but Claude cannot run shell commands or create Word, Excel, PowerPoint or PDF files, and it writes Markdown, HTML or CSV files instead. Fix the policy or certificate and move those devices to the `.msix` package.